Shop owners message a recycling contractor's assistant with "our dumpster is full", yet the pickup function stays undiscovered. It is named `sched_svc_call` and described as "Creates a service call".

The assistant runs `claude-opus-5` with the regex variant of the tool search tool on the Claude API. Claude searches with broad patterns such as `".*weather.*"`, not exact matches, so here it might try `".*dumpster.*"` or `".*pickup.*"`. Patterns are matched against tool names, descriptions, argument names and argument descriptions, and none of this tool's text contains those words. Adding common keywords to the description makes the deferred tool easier to discover without renaming it:

```json
{
  "name": "sched_svc_call",
  "description": "Schedule a pickup or collection for a full dumpster, bin or recycling container",
  "input_schema": { "type": "object" },
  "defer_loading": true
}
```

Matching is case-insensitive, so one spelling of each keyword is enough regardless of capitals.